A hotel chain runs its Claude Enterprise MCP tunnel in several places: two Helm installs in one cluster, a stopped install kept as a spare, and a Docker Compose install with an added host. After a token leak, the Owner asks which certificates on the tunnel are legitimate. The engineer checks only the busiest install and gets one answer.

The leak check needs a list covering all of them. The engineer prints the certificate authority (CA) fingerprint of each install of the tunnel, including stopped ones and any that share a cluster or host. On Helm, each command uses that install's own name and cluster context. On Docker Compose, each runs in that install's own deployment directory. An added host uses its first host's CA.

The Owner later compares this list with **Certificates** on the tunnel's page.